**Reading conversation data from Zoom IQ**

Five APIs read Zoom IQ conversation data without write access. Four of them, List conversations, Get conversation information, Get conversation interactions and Get conversation content analysis, have both current and [Deprecated] entries, whereas List scheduled meetings has a single entry. The classic OAuth scopes reference in the partner-built Zoom plugin for Claude groups them under `iq_conversation:read`, described as "View your conversations information", and `iq_conversation:read:admin`, described as "View all conversations information".